A colleague updates a shared agent on Claude Managed Agents (beta), and the next session started with only the agent's ID runs on the updated configuration. That is the default: new sessions receive the latest version. A service that should keep starting sessions on a known version has to name it when calling `POST /v1/sessions`, by setting `agent` to the object `{type: "agent", id, version}`.